**`fast-mode-2026-02-01`: what it does to retries on Google managed Claude**

`fast-mode-2026-02-01` is a beta to omit on Claude Models on Google Cloud (Google managed) when refused requests are retried by client-side fallback or by your own code. It adds nothing, since fast mode works on that platform without it. It also causes failures: any standard-speed request that carries it returns a 400 error. The Claude SDK's refusal fallback middleware would include the beta again on its retry, so a retry at standard speed would hit that error.